Rules-based systems and natural language processing (NLP) can handle predictable documentation, but Anthropic's April 8, 2026 article on Carta Healthcare says they fall short for clinical data abstraction, the work of turning patient records into registry-ready data. The reason given is inconsistency. One hospital may record a finding in a structured field while another buries the same finding as free text in a clinical note. When extraction goes wrong, the result is flawed quality data that undermines the clinical registry.